# Code review: a preflight script for Claude Code mods

**Submitted script.** It is meant to confirm that Claude Code can load mods, the hooks modules that plugins supply, before a scheduled non-interactive run.

```shell
cd ./first-mod
claude plugin test
claude -p "Run the nightly check" --plugin-dir . 2>/dev/null
```

**Comment 1, lines 1 and 2.** To learn whether the setup lets mods load at all, run `claude plugin test` from a directory that doesn't hold a mod. Move the call out of `./first-mod`. No installed mod and no session are needed. The passing message includes `no hooks module to load`.

**Comment 2, line 2.** Handle `hooks modules are turned off here` as well. It means a setting is blocking mods, and the candidates are `disableAllHooks` in your own settings or your organization's policy.

**Comment 3, line 2.** A pass is not a guarantee. The command is silent about `allowManagedModsOnly`, an organization setting that permits only the organization's own mods and makes Claude Code refuse a mod you install.

**Comment 4, line 3.** Remove `2>/dev/null`. A `claude -p` run has no transcript, so a refused hooks module is reported on stderr, in a line that starts with the mod's name and says `hooks module not loaded`. The words after `not loaded:` give the reason.

**Comment 5, line 3.** Tell the two settings refusals apart when you log them. `disableAllHooks in managed settings` means your organization turned off hooks from installed plugins. `only managed plugins and built-in plugins run` means that `allowManagedHooksOnly` is set, or that `disableAllHooks` sits in some settings file other than managed settings.